**Q: I'm wiring up an upload form against the Claude API. What fields can go in the body of `POST /v1/files`? I assumed there'd be a long list of options.**

The list is short: the Upload File endpoint, one of the beta Files methods, has two form-data parameters. `file` carries the binary file you're uploading. `expires_in_seconds` is an optional number giving how long after upload the file should last, from 3600 to 7776000. A request using both looks like this:

```bash
curl https://api.anthropic.com/v1/files \
    -H 'Content-Type: multipart/form-data' \
    -H 'anthropic-version: 2026-10-21' \
    -H "Authorization: Bearer $ANTHROPIC_API_KEY" \
    -F 'file=@/path/to/file' \
    -F 'expires_in_seconds=3600'
```

Since the expiry field is optional, you can drop that last line.